**Q: I'm fairly new to GitHub Actions and inherited a workflow that hands environment variables to Claude Code Action through something called `claude_env`. How do I do that on v1.0?**

Use the `settings` input. In Claude Code Action v1.0, `claude_env` is deprecated and replaced by `settings`, a JSON value that holds an `env` object, and your variables become keys of that object. The v0.x form looked like this:

```yaml
claude_env: |
  NODE_ENV: test
  CI: true
```

The v1.0 form is JSON, and the migration guide's example writes both values as quoted strings:

```yaml
settings: |
  {
    "env": {
      "NODE_ENV": "test",
      "CI": "true"
    }
  }
```